**Turning on device verification for Remote Control, by plan**

No device verification applies to Claude Code Remote Control sessions until someone switches it on, since the feature starts off. Who switches it on depends on the plan. An individual on Pro, Max, or Ultra opens the Cowork or Account page in settings and enables **Require trusted devices** for their own account. In a Team or Enterprise organization, the decision belongs to an Owner and covers every member. All five plans offer this feature, called Trusted Devices.